**Decision guide: where to look when starting a Zoom REST API integration**

The `build-zoom-rest-api-app` skill, part of the partner-built Zoom plugin in `anthropics/knowledge-work-plugins`, answers different early questions in different files.

**If the question is how to authenticate,** open `concepts/authentication-flows.md`, which covers the S2S (Server-to-Server), User, PKCE and Device Code OAuth flows. The skill associates Server-to-Server OAuth with backend automation and User OAuth with PKCE with user-facing apps. It also lists Zoom's official sample repositories under github.com/zoom:

- For a general OAuth sample, use `oauth-sample-app`.
- For an S2S OAuth starter, use `server-to-server-oauth-starter-api`.
- For an S2S token sample, use `server-to-server-oauth-token`.
- For S2S in Python, use `server-to-server-python-sample`.
- For User OAuth, use `user-level-oauth-starter`.

**If the question is how to form a request,** open `concepts/api-architecture.md`. It covers REST design, base URLs, regional routing, the `me` keyword, ID versus UUID and time formats.

**If the question is how much traffic is allowed,** open `concepts/rate-limiting-strategy.md`, the third concept guide, for limits by plan, retry patterns and request queuing.

**If the question concerns a specific resource,** go to the reference files. The Core APIs group handles meetings (`meetings.md`), users (`users.md`), webinars (`webinars.md`), cloud recordings (`recordings.md`), reports (`reports.md`) and accounts (`accounts.md`). The Communication group handles Team Chat (`team-chat.md`), chatbots (`chatbot.md`), Zoom Phone (`phone.md`), Zoom Mail (`mail.md`) and Zoom Calendar (`calendar.md`). All of these files are in the skill's `references/` directory.